**What a Shared Claude Code Session Contains**

Claude Code lets you share two kinds of session by link: a cloud session and a Remote Control session. Someone who is able to open the link can read the conversation. Sharing a claude.ai chat is a different feature with its own instructions, and nothing below describes it.

A shared session includes much more than the visible exchange of messages. Recipients get the conversation so far together with Claude's tool calls and the results of those calls. That material falls into four groups.

*The conversation itself.* Recipients read your prompts, see images you added and the names of files you attached, and read both Claude's replies and its thinking.

*The code work.* File contents that Claude read, wrote or edited are visible, as are commands that you or Claude ran, along with their output. A key or token that showed up in a message, a file or command output is therefore readable too.

*Material from elsewhere.* When Claude searches GitHub, the results are part of the session, and they can include private repositories that the recipient has no ability to open. A connector links Claude to an outside service, and whatever it returned, such as emails, documents or Slack messages, is included. Web pages Claude read and screenshots it took are included as well.

*Details of your configuration.* Recipients learn the names of the connectors Claude used. If Claude looked up connectors, skills or plugins, recipients see their names and descriptions too.